A customer support director was setting up an AI agent and could not decide which work it should finish alone and which it should bring back to a person.

Asana's principle for its AI Teammates, stated by Chief Product Officer Arnab Bose in Anthropic's Q&A, is that they "should be autonomous on execution, but humans own the decisions." Execution work, such as drafting a brief, triaging requests or flagging compliance gaps, the AI Teammate handles on its own. When a judgment call arises, it surfaces the decision to a human along with the context that person needs. The line is not fixed: teams can adjust how much autonomy an AI Teammate has based on the stakes involved.